To count cloud conversations with Claude across a franchise restaurant group, a script reads organization IDs from a hand-kept spreadsheet and sends one request for each. Whenever someone forgets to add a newly opened region, its numbers vanish from the weekly total.

The spreadsheet is unnecessary. The Compliance API's remote session list, `GET /v1/compliance/apps/sessions/remote`, is organization-wide by default: a request with no `organization_ids[]` parameter covers every claude.ai organization that the key can read. Each returned session carries `organization_uuid`, which the script can group on.

When a regional director wants only some organizations, one request can pass up to 500 `organization_ids[]` values to narrow the scope. The endpoint is available only to Claude Enterprise organizations and needs a Compliance Access Key with the `read:compliance_user_data` scope.